**So my task was running along in the MCP Inspector's web client, and suddenly a dialog popped up asking me a question. What's that about, and what happens when I answer?**

On a modern-era connection (MCP revision 2026-07-28), a task that needs more information moves to the `input_required` state and surfaces an embedded elicitation, the question it needs you to answer. The Inspector displays it in the pending-request modal, the dialog that the web client opens whenever a request is waiting on you.

When you answer, the Inspector sends `tasks/update` carrying your answers as `inputResponses`. The next `tasks/get` poll then completes, and the completed task inlines its result.